**I set up a one-off team sync and now want it every week. Can Claude make it recurring, or do I have to recreate it?**

There is no need to recreate it. As the organizer, open the meeting for editing and ask Claude for Outlook, for example "Make this weekly through the end of June." The request works on a new invite, a saved meeting, or a whole series.

Before changing anything, Claude lists the pattern, dates, time, and time zone it will set and waits for you to allow the change. Nothing is saved or sent until you click Save or Send in Outlook. All-day events are not supported.